The ElevenLabs <> Claude cookbook, a voice assistant guide in Anthropic's claude-cookbooks repository, runs in a Python virtual environment created inside `claude-cookbooks/third_party/ElevenLabs`. The activation command depends on the operating system, and dependencies are installed with the environment activated.

```bash
cd /path/to/claude-cookbooks/third_party/ElevenLabs
python -m venv venv
source venv/bin/activate  # On macOS/Linux
# OR
venv\Scripts\activate     # On Windows
pip install -r requirements.txt
```